**Incident Review: The Email That Went Out Before Anyone Was Asked**

**What happened.** An internal assistant, built on the Claude API with the Anthropic Go SDK's beta tool runner (`BetaToolRunner`, `toolrunner` package), sent an email nobody had approved. The confirmation prompt lived in the loop surrounding the runner.

**Cause.** That placement cannot work in Go. The runner always executes the tools Claude requests and adds both the assistant message and the tool results on its own, which leaves the outer loop unable to deny anything.

**Fix.** The team moved the check into the handler, the function the runner invokes for the tool, ahead of the line that sends mail:

```go
type SendEmailInput struct {
    To string `json:"to" jsonschema:"required"`
}

sendEmailTool, err := toolrunner.NewBetaToolFromJSONSchema("send_email", "Send an email",
    func(ctx context.Context, input SendEmailInput) (anthropic.BetaToolResultBlockParamContentUnion, error) {
        if !approved(input.To) {
            return anthropic.BetaToolResultBlockParamContentUnion{}, fmt.Errorf("denied by the user: %s", input.To)
        }
        if err := sendEmail(input.To); err != nil {
            return anthropic.BetaToolResultBlockParamContentUnion{}, err
        }
        return anthropic.BetaToolResultBlockParamContentUnion{
            OfText: &anthropic.BetaTextBlockParam{Text: "sent to " + input.To},
        }, nil
    },
)
```

`approved` and `sendEmail` are the team's own functions. A refusal now reaches Claude as a `tool_result` marked `is_error: true`, and `sendEmail` is never reached.

**Second defect.** During testing, one turn contained two `send_email` calls, and two prompts appeared on the terminal interleaved. The runner executes a turn's handlers concurrently, so an approval gate has to tolerate parallel calls. The team serialized the prompt with a mutex:

```go
var promptMu sync.Mutex

func approved(to string) bool {
    promptMu.Lock()
    defer promptMu.Unlock()
    return askOnTerminal(to) // the team's own prompt function
}
```

**Also verified.** `MaxIterations` remains set, so the loop stays bounded.